Fifty US dollars a month is the highest limit a person can choose when linking an organization to a not-yet-live Linked billing app on Claude Platform, a beta feature. A lower amount is allowed, but going without a limit is not. Everyone who links during this period sets this limit, known as the monthly spend cap.